**Lab notes: why one prompt was not a fair comparison across Claude models**

We sent the same TypeScript request through the Claude API to several models, changing only `model`. The request had `max_tokens` and `messages` and nothing else. The comparison was uneven, because the unset fields resolve differently per model.

*Thinking was not constant.* Opus 4.8 and Opus 4.7 answered without thinking, since omitting the `thinking` field meant none on those two. Claude Opus 5 ran adaptive thinking, treating the bare request the same as one with `{ type: "adaptive" }`. Any code carried from Opus 4.8 or Opus 4.7 to Claude Opus 5 meets this same change. Claude Haiku 5.5 also has adaptive thinking on by default. Claude Opus 5.6, Claude Sonnet 5.6 and Claude Opus 5.5 think on every request.

*Effort was not constant.* Effort is the setting for thinking depth. Left unset, it was `high` on Claude Opus 5 and `medium` on Claude Opus 5.6, Claude Sonnet 5.6 and Claude Opus 5.5.

*Our logs hid the difference.* We recorded thinking text and saw none, and wrongly concluded that no model had thought. On Fable 5/5.1/5.2, Mythos 5/5.1/5.2, Opus 4.7+ and Sonnet 5+, display defaults to omitted, so the text is empty until the request opts in with `display: "summarized"`.

For the rerun among Claude Opus 5, Claude Opus 5.5, Claude Opus 5.6 and Claude Sonnet 5.6, we pinned all three settings:

```typescript
const response = await client.messages.create({
  model: MODEL_ID,
  max_tokens: 16000,
  thinking: { type: "adaptive", display: "summarized" },
  output_config: { effort: "medium" },
  messages: [{ role: "user", content: "Plan a three-stop delivery route." }],
});
```